SEP-2596 (created 2026-04-17), the Model Context Protocol (MCP) feature lifecycle policy, requires a SEP, meaning a proposal that goes through community review, to deprecate a feature but not to remove it. The deprecation SEP carries the two judgments that need review: the decision to retire the feature and the choice of migration path. Once that SEP is Final, the project has committed to removal and fixed the earliest date, so carrying out the decision on schedule adds no new judgment.